**I read that the Claude API validates tool parameters while streaming. Can my file-writing tool skip its own checks, then?**

No. Your application should always validate a tool's inputs before executing it. By default, the API does buffer and validate each tool-input parameter before emitting any `input_json_delta` event (a streamed fragment of the input) for it. Setting `eager_input_streaming: true` on a tool turns that buffering off, which changes the timing and the validation guarantee. On Claude Opus 5.6 and Claude Sonnet 5.6, a tool that also sets `strict: true` is still checked. Whichever settings you use, run your own check first. For a file-writing tool, confirm that the path and the file body are present and acceptable to your application, and write to disk only once they pass.